The head of IT at a regional retailer has a small team and already pays for a security platform. He wonders whether bringing a strong AI model into his defenses means his staff must operate it themselves.

Anthropic's May 21, 2026 article "How our partners are putting Opus to work for cybersecurity" says it doesn't. Anthropic explained that it works with partners building on Claude Opus because the fastest path to adoption differs by team. Some teams may use Claude directly, others through a platform they already run, and others through a services partner who knows their environment.

The company's underlying argument was that AI is changing how quickly vulnerabilities are found and exploited, and that the clearest response is for security teams to put highly capable models to work on their own defenses. The retailer's IT head can weigh all three routes.